**When a self-hosted runner rejects a setting or can't read something**

A Claude Code session in a self-hosted environment may report that its runner disallows a setting, with the text `The runner doesn't allow a setting in`, or that the runner is unable to read something, with the text `The runner can't read`. For either message, look into repository-committed permission rules and into the flag named `--confine-repo-settings`.